An engineer on a warehouse management product generates tool definitions automatically from internal function labels such as `inventory.count` and `Move pallet`. Before wiring them to the Claude Messages API, she wants to know whether those labels can be used as they are.

They can't. A client tool is a function your code runs when Claude asks for it, and its `name` must match this regular expression:

```
^[a-zA-Z0-9_-]{1,128}$
```

The pattern permits uppercase and lowercase letters, digits, underscores and hyphens, with a length of 1 to 128 characters. The period in `inventory.count` and the space in `Move pallet` fall outside it. Names like `inventory_count` and `move-pallet` match. Her generator should convert each label to an allowed form, check the length, and keep a mapping back to the original function, so the right code runs when Claude's response names the tool.